Skeptical executives told a development lead they would believe an old calculation program could be rewritten only when they saw new code produce the same numbers. Weeks 3-4 of the example timeline in Anthropic's Code Modernization Playbook address this. The team deploys Claude Code to analyze the legacy code, with AI agents reading the programs, extracting business logic and documenting hidden dependencies. The work includes initial translations to Java or Python, data flow diagrams and identifying technical debt patterns. The team then builds a proof of concept that modernizes a critical subroutine or calculation routine and runs it side by side with the original, showing identical outputs. According to the playbook, this phase exposes complexities such as implicit precision handling and undocumented business rules, which inform the production migration.